Two Claude models compared at default settings may be running at different levels on the Claude Platform's cost-for-intelligence control. A developer who tests Claude Sonnet 5.5 against Claude Opus 5.5 with defaults gets `high` on the Sonnet model and `medium` on the Opus model. Comparing both at `high` means changing the value for Claude Opus 5.5 only. The control is the effort level, which can be chosen for each request.